**Review comments on a draft report: Claude cost-reduction results**

The draft summarizes an eval-driven search for a cheaper Claude model and effort configuration on a frontier-hard eval. Its headline reads:

> The winner cuts cost 50% against the same model at high effort and 48% against the old-model baseline, at equal quality.

**Comment 1: these are the best-case figures.** The -50% and -48% readings come from the single cheapest selection pass, the run used to pick the winner. Means over fresh runs gave -46% against the high setting and -43% against the baseline. Report those means and never the favorable end of a spread.

**Comment 2: name the billing basis.** Both arms were costed from the eval harness's own token ledger. Re-priced the way the Claude API bills cached tokens, using exact token counts from the cache breakpoints, the reductions are a few points smaller, and the baseline comparison lands near -40%. The comparison is like-for-like under either accounting because both arms share it, but the reader should know which one produced the number.

**Comment 3: "equal quality" overstates the result.** The confirm, a set of fresh runs whose criteria were registered in advance, failed its stability clause. After 11 of 20 at selection, the unchanged configuration drew 11, 6 and 11. The headline belongs to the confirm, not the selection round.

**Suggested rewrite:**

> On fresh-run means and the harness ledger, the winner costs 46% less than the same model at high effort and 43% less than the old-model baseline (about 40% on API billing). Cost cut firm, mean quality comparable within noise, noisier than baseline.